**The Usage tab for a published Claude directory plugin**

The **Usage** tab appears on a published plugin's page in the Claude directory developer portal at claude.ai/directory/manage. It reports how many accounts install and use the plugin, which version those accounts are on, and whether the plugin loads and its MCP servers respond without errors. Access follows the portal as a whole, which is open to the people who can submit to the directory.